**Nested routes compared: inherited action or separate action?**

A route nested below a resource ID on Claude Platform on AWS is authorized in one of two ways. It either shares the AWS IAM action of its parent or has a dedicated action. Three families in the `aws-external-anthropic` namespace show the difference, and a policy author has to check each one.

*Skills share on reads.* `GetSkill` authorizes four routes: `GET /v1/skills/{id}`, `GET /v1/skills/{id}/versions`, `GET /v1/skills/{id}/versions/{version}` and `GET /v1/skills/{id}/versions/{version}/content`. The remaining top-level routes use `CreateSkill` (`POST /v1/skills`), `ListSkills` (`GET /v1/skills`) and `DeleteSkill` (`DELETE /v1/skills/{id}`).

*User profiles separate their nested route.* `POST /v1/user_profiles/{id}/enrollment_url` requires `CreateUserProfileEnrollmentUrl`. Neither `CreateUserProfile` (`POST /v1/user_profiles`) nor `UpdateUserProfile` (`POST /v1/user_profiles/{id}`) stands in for it. The family is completed by `ListUserProfiles` (`GET /v1/user_profiles`), `GetUserProfile` (`GET /v1/user_profiles/{id}`) and `DeleteUserProfile` (`DELETE /v1/user_profiles/{id}`).

*Telemetry destinations give their workspace list three actions.* Reading `GET /v1/organizations/telemetry_destinations/{id}/workspaces` takes `ListAccountTelemetryDestinationWorkspaces`, which is account-scoped and needs `Resource: "*"`. On the path `.../workspaces/{workspace_id}`, `POST` takes `AddTelemetryDestinationWorkspace` and `DELETE` takes `RemoveTelemetryDestinationWorkspace`. These two apply only on a destination whose **Workspaces** option is **Selected**. Because of their verbs, a policy that denies `aws-external-anthropic:Create*`, `Update*` or `Delete*` still allows adding and removing workspaces.

In CloudTrail, skill and user profile actions are Data events (data-plane operations), while the three telemetry workspace actions are Management events (control-plane operations).